# Six misconceptions about parent-level Claude usage reports

A parent organization has child organizations linked under it. With a `read:analytics` key created at the parent level, both endpoints of the beta Usage and Cost Analytics API report across those children. These beliefs about such reports are wrong.

**"Each child gets its own row automatically."** Rows sum across the children by default. Splitting them takes `group_by[]=organization_id`.

**"Any key can split or filter by organization."** Only a parent organization's key can send `group_by[]=organization_id` or the `organization_ids[]` filter, which narrows the report to the listed children.

**"A wrong ID will raise an error."** An ID in `organization_ids[]` that isn't one of the parent's children matches nothing. Other filters are equally quiet: an unknown API key ID, an unknown workspace ID or a misspelled `models[]` value simply matches nothing, although the legacy Usage and Cost API returned errors for unknown key and workspace IDs. Each list holds up to 100 values.

**"The report reflects membership during the period."** It reflects membership when the request is made. A child that joined recently contributes its usage from before joining, and an organization that has left contributes nothing.

**"Every child is counted."** Child organizations with HIPAA readiness enabled are left out, and the response carries no notice of the omission.

**"Last month is settled."** Values can still change, and no fixed date makes a month final. An empty `data` list paired with a `null` `data_refreshed_at` means that no data is available anywhere in the requested range.